An auction site ran a flash sale with Claude writing lot descriptions, and the developer queried usage for the sale's exact start and end times. The totals included activity from before the sale opened and missed its final stretch.

The Usage and Cost Analytics API (beta) rounds both `starting_at` and `ending_at` down. With `time_bucket_width` set, they move to a UTC bucket boundary; without it, they move to the hour. For instance, with `time_bucket_width=1h`, `2026-09-01T10:43:00Z` is treated as `2026-09-01T10:00:00Z` and `2026-09-01T15:43:00Z` as `2026-09-01T15:00:00Z`, so the response covers 10:00 to 15:00 UTC.

To include the last partial hour, set `ending_at` to the next boundary, `2026-09-01T16:00:00Z`. For edges that follow the sale to the minute, use `time_bucket_width=1m`, which allows a span of up to 24 hours. Any time bucket makes `ending_at` required.